Errors surface at two levels when a Go program streams Claude's tool-use turns: once when the loop hands over the event stream for an API call, and again for each event read from that stream. Each `range` statement therefore binds an `err` value alongside its data, and both deserve a check. This pattern belongs to the Go SDK's beta tool runner in its streaming form, built by `client.Beta.Messages.NewToolRunnerStreaming(tools, anthropic.BetaToolRunnerParams{...})` and traversed through `AllStreaming`.

```go
for events, err := range runner.AllStreaming(ctx) {
	if err != nil { // outer level: one API call
		log.Fatal(err)
	}
	for event, err := range events {
		if err != nil { // inner level: one event
			log.Fatal(err)
		}
		fmt.Println(event)
	}
}
```